One photo on a business's website is no basis for a color palette. The colors Claude should take are the two or three that recur across the site, typically in its header, buttons or logo background, and the font is whatever font-family the page's own stylesheet declares. Only what is structurally there, in the site's CSS or in repeated markup, qualifies. Anthropic's Small Business plugin sets these limits under brand token extraction in the smb-onboard skill's website-research reference.